**Writing a Go client for `claude-opus-5-6`. If I leave `Thinking` unset, does that mean no thinking?**

No. Claude Opus 5.6 uses adaptive thinking on every Messages API request, including one that never mentions thinking. Two forms are valid: omit the field, or send it with the type `"adaptive"`. Adaptive thinking is on in both cases. The field is spelled `Thinking` in the Go and C# SDKs and `thinking` elsewhere. Any other thinking setting can return a 400 error, so check your shared request code for values left over from an older model. To get less thinking from Claude Opus 5.6, lower the effort level in `output_config`.